Without brand guidelines, the `brand-review` skill in Anthropic's Marketing plugin performs a generic review in three parts. Clarity asks whether the main message is clear within the first paragraph, sentences are concise, the structure is logical, and ambiguous statements or unclear references are absent. Consistency covers tone, formatting and terms, with no switching between synonyms for the same concept. Professionalism checks for typos, grammatical errors and awkward phrasing, a tone suited to the intended audience, and claims that are supported or substantiated.